Phrases such as "transcribe audio file", "transcribe video file", "batch transcription", "fast mode transcription", "build platform jwt" and "zoom scribe" are triggers for one reference skill in the Zoom plugin for Claude. That skill explains how to transcribe a single file synchronously, run asynchronous batch jobs, receive batch status updates by webhook, generate a Build-platform JWT and handle credentials, and pseudo-stream a browser microphone by repeatedly uploading short files. The skill is `scribe`, the plugin's reference for Zoom AI Services Scribe.